**Async tools: calls that are excluded**

Async tools let a Claude API application answer a slow custom tool call with `status: "running"` and send the outcome later. These calls are among those that can't be async:

- Calls to a server tool or an MCP connector tool
- Calls to an Anthropic-schema client tool, such as bash, text editor, memory or computer use
- Calls to the wait tool itself
- Calls that Claude's code made through programmatic tool calling
- Calls whose result has `tool_reference` blocks, which must go in one final first result